There is no download-only grant in the network settings of a Claude Managed Agents (beta) environment, because access is given per host and not per operation. Once a host is allowed, the sandbox can publish a package or run `git push` against it, and a prompt injection could send sandbox files there. A second control matters when the agent retains `bash`: that tool's `permission_policy` (`permissionPolicy` in Java and PHP, `PermissionPolicy` in C# and Go).